Every layer that needs to recognize a model name, such as your SDK, your framework, or a gateway, has to be current before requests reach a new model. Cloud users have extra setup: Microsoft Foundry needs a deployment hosted on Anthropic, and Amazon Bedrock needs a check of the endpoint and the regional prefix. Ahead of all that, confirm availability on your platform. This groundwork applies from any starting model when Messages API code switches to Claude Opus 5.6, whose ID is `claude-opus-5-6`.